**Which Claude model IDs work with server-side fallback? I want to check ours before writing any code.**

Ten models support server-side fallback, the beta feature that retries a safety-classifier refusal on another model (header `server-side-fallback-2026-07-01`, on the Claude API and Claude Models on Google Cloud, Anthropic managed). Grouped by family:

- **Fable:** `claude-fable-5-2`, `claude-fable-5-1`, `claude-fable-5`
- **Mythos:** `claude-mythos-5-2`, `claude-mythos-5-1`
- **Opus:** `claude-opus-5-6`, `claude-opus-5-5`, `claude-opus-5`
- **Sonnet:** `claude-sonnet-5-6`, `claude-sonnet-5-5`

Compare the exact version, since the families don't cover the same range: Fable and Opus include a plain 5 release on this list, while Mythos and Sonnet appear with two versions each.